The `/matter-intake` skill in the litigation-legal plugin of Anthropic's claude-for-legal repository sets the party role according to the `## Side` setting in the practice profile, the plugin's `CLAUDE.md` configuration file. When `## Side` is `plaintiff`, `defense` or a "both — default X" variant, Claude is told to pre-fill the role from that default and confirm it. When it is `varies by matter`, Claude is told to ask cold. The skill adds: "Never silently assume a posture the practice profile hasn't set."